The `grep` tool of the `agent_toolset_20260401` toolset in Anthropic's beta Managed Agents API searches file contents for a regular expression and returns the lines that match. The expression is supplied as a string in the `pattern` field of the tool's input payload, whose type is named `BetaManagedAgentsAgentToolset20260401GrepInput`.

```json
{
  "pattern": "TODO|FIXME"
}
```